**We kept old messages because an async call spanned a compaction. Are we stuck carrying them forever?**

No. With async tools and the `compact_20260112` threshold edit on the Claude Messages API, wait for a later `compaction` block that meets two conditions: it has a summary, and no call was running at it (no call's latest result before the block has `status: "running"`). Then you can drop every message before that later block.

Watch for one side effect. If the dropped messages include a `tool_addition` or `tool_removal` block, used for mid-conversation tool changes, dropping them undoes that block too. Requests that send the `thread` field have their own limits with async tools, so check those first.